Ves Stoyanov, Head of AI at Tome, described the research behind a sales approach in Anthropic's case study: "We need to understand the owners' strategic priorities and initiatives, how our product relates to them, and the usual approaches to potential clients." He added that this process takes on the order of a few hours if done manually at the depth that would be used for important clients. Tome's Claude-powered sales assistant automates this research.